### `events.list` and `events.data` for Managed Agents sessions

The `list` method under `client.beta.sessions.events` is the polling call for Claude Managed Agents in the Anthropic Python SDK. It takes a `session_id` and returns an object whose `data` attribute holds the session's events. Every event in `data` exposes a `type` and an `id`, which is enough to print a simple log:

```python
events = client.beta.sessions.events.list(
    session_id=session.id,
)
for event in events.data:
    print(f"{event.type}: {event.id}")
```